# Questions about defaults and limits in Claude Code on Google Cloud's Agent Platform

These answers apply when Claude Code reaches Claude through Google Cloud's Agent Platform, formerly Vertex AI.

**Does prompt caching need to be switched on?**
No, it is enabled automatically, and the cache TTL (time to live) defaults to 5 minutes. `DISABLE_PROMPT_CACHING=1` turns caching off. `ENABLE_PROMPT_CACHING_1H=1` requests a 1-hour TTL, and cache writes with that TTL are billed at a higher rate. The main conversation and the requests that Claude Code makes outside it can also be given different TTLs.

**Why are MCP tool definitions loaded upfront for some models?**
Model generation determines whether Claude Code uses MCP (Model Context Protocol) tool search or upfront loading. Tool search is on by default for Claude Opus 4.5, Sonnet 4.5, Haiku 4.5, and later. Earlier models get upfront loading, because their Agent Platform serving stacks reject the beta header that tool search requires. `ENABLE_TOOL_SEARCH=true` doesn't change that for earlier models.

**Where did `/logout` go?**
The command is unavailable on Agent Platform, since Google Cloud credentials handle authentication.

**Who raises rate limits?**
Contact Google Cloud support.

**Why was my region value ignored?**
A value that doesn't look like a region or location name, such as one containing a slash, dot, or space, counts as unset. For `CLOUD_ML_REGION`, Claude Code then uses `us-east5`. For a per-model `VERTEX_REGION_CLAUDE_*` variable, it tries the variable named in that variable's row of the environment variables reference, if there is one, and then `CLOUD_ML_REGION`.